Rosa runs a marketing channel in Slack and wants Claude to remember three things: her team likes summaries as short bullet lists, they decided to skip the spring webinar, and Ben owns the newsletter. She is about to ask engineering to add all of it to the company's shared instructions for Claude.

Channel memory in Claude Tag is the better home. A channel's preferred output format, a one-off decision the channel made, and who owns what in the team all go in channel memory and not in the skills repository. The skills repository is a git repository of instructions for tools and processes, and its skills reach every channel under the scope. Rosa's bullet preference would then reach teams that never asked for it. The repository suits material such as a runbook that any team would reuse.